# Internal help desk reply: "My chat stopped accepting messages"

**Ticket.** After an administrator deleted my project through the Compliance API, one of my claude.ai chats no longer takes messages. The chat was not in that project.

**Reply.** The deleted project was in the new projects experience, where a project holds remote sessions instead of chats. In a Claude Enterprise organization, Delete project on such a project can affect chats located in any project or in none. The response does not name them, so the administrator received no list. Two kinds of chats are exposed.

1. *Chats from a classic project that was upgraded.* These can continue in sessions in the cloud. The upgrade moves most of the owner's sessions to the new project, and Delete project can delete some of them. The chat itself stays and Get chat messages keeps returning its messages, but it can stop taking new ones and lose whatever only its session held. If you want it removed entirely, the administrator calls Delete chat.
2. *Chats opened from a Cowork session.* When the project's owner opened a chat from a Cowork session that the delete removes, the chat can stop taking messages. Do not count on it remaining.

**Note for administrators.** Deletes cannot be reversed, so export first from three places: the project's sessions, its attachments, and the owner's chats. Find those chats by owner alone, with no `project_ids[]` filter:

```bash
curl --fail-with-body -sS -G \
  "https://api.anthropic.com/v1/compliance/apps/chats" \
  --data-urlencode "user_ids[]=$OWNER_ID" \
  -H "x-api-key: $ANTHROPIC_COMPLIANCE_ACCESS_KEY" \
  -H "anthropic-version: 2026-10-21"
```

The session export has a gap to account for: some older sessions can be absent from the session list and still be removed by the delete.